An IT team has an internal dashboard that shows who belongs to which group and what each group may do, built on Anthropic's Admin API. After the move to Claude API version `2026-10-21`, the role names and group columns are blank.

Responses in `2026-10-21` no longer include the old names of renamed fields, so the dashboard is reading keys that are absent. Three RBAC changes apply:

| Endpoints | Old name | New name |
| --- | --- | --- |
| RBAC groups: create, list, retrieve, update | `roles` | `role_ids` |
| RBAC group members: list, add, and the response to removing a member | `group_id` | `rbac_group_id` |
| RBAC roles: list, retrieve | `name` | `display_name` |

The team updates its parsing to read `role_ids` on groups, `rbac_group_id` on members and `display_name` on roles. If it uses an Anthropic SDK version that sends `2026-10-21`, the old names are missing from the types too.